**Going from Claude Opus 5.5 to Claude Fable 5.2: what do I do first, change the model string?**

Check your data retention arrangement before the model string. Claude Fable 5.2 requires 30-day data retention. If your organization has a legacy zero data retention (Legacy ZDR) arrangement, start by enabling 30-day retention for the workspace, or by confirming eligibility with your Anthropic account team. Skip that step and every Claude API request to Claude Fable 5.2 returns a 400 `invalid_request_error`. Once retention is settled, update the model ID, shown here in Python:

```python
model = "claude-opus-5-5"  # Before
model = "claude-fable-5-2"  # After
```

The ID is one step of several; effort, rate limits and refusal handling also need review.